Three is the cap on research topics searched in a single meeting prep run, and the advisor's own topics take priority. If the advisor names more than three, the first three are dispatched and the chat says which were left. Free slots are filled after the data pull, in a second dispatch, from subjects named in CRM notes, meeting notes or correspondence; a subject inferred from a figure doesn't qualify. When there is no topic at all, research does not appear in the document. These limits come from the `/pre-meeting` skill in Anthropic's Claude for Financial Advisors plugin.